The budget of a Claude Managed Agents (beta) session determines whether more messages get through. Once a session with async tools has reached its budget, the API rejects a `user.message` event with status 400. Raise the budget or remove it to fix the error. When raising it, remember that the amount is expressed in cents, so "500" means $5.